`defer stop()` inside a goroutine ties the Go SDK's session tool runner, which executes allowed custom tool calls for Claude Managed Agents, to your event-following function. Here `followSession` is that function, written by you, and `runCtx` is also the context handed to `client.Beta.Sessions.Events.NewToolRunner`.

```go
runCtx, stop := context.WithCancel(ctx)
go func() {
    defer stop()
    followSession(runCtx)
}()
```

As soon as `followSession` returns, the context is cancelled and the runner stops. The function therefore has to keep reconnecting until the turn is over.